Unique per-request payload is the part of a Claude API request that differs on every call, and prompt caching can never cover it. It therefore limits the caching savings ceiling, the most that caching could save. When a workload consists mostly of such payload, or is already well cached, the ceiling is small. Sizing it takes two inputs together: the measured `uncached_input_tokens` and a profile of how the code builds its requests, which shows how much of that input is shared.